The opening characters tell apart the two IDs in the sample reply of the Claude API's beta Get Workspace Member endpoint. In that example, `wrkspc_01AbCdEfGhJkLmNpQrStUvWx` begins with `wrkspc_` and identifies the Workspace, so it appears under `workspace_id`. The other value, `user_01WxYzAbCdEfGhJkMnPqRsTu`, begins with `user_` and identifies the User, in the field `user_id`.